Two setups for reading charts with Claude Sonnet 5.5 were compared in testing. One ran at `max` effort, where effort controls how much the model thinks, with no tools. The other ran at `high` effort and could work on the image directly. The second was more accurate and cost a fraction as much. What it had was a tool to crop, zoom, or run code on the image, an addition that improves dense chart reading at any effort level.